The section layout of a practice profile in Anthropic's `ai-governance-legal` plugin comes from a template kept at `${CLAUDE_PLUGIN_ROOT}/CLAUDE.md`. The filled-in profile is saved elsewhere, at `~/.claude/plugins/config/claude-for-legal/ai-governance-legal/CLAUDE.md`, and any parent directories missing from that path are created along the way. Using the template as a scaffold and writing the result to the config path are both instructions of the plugin's `cold-start-interview` skill in the `claude-for-legal` repository.